Each time a client returns to his pet-supply assistant, Omar pastes the previous chat transcript into the first message so that the agent knows the dog's breed and diet. The pasted history keeps growing.

Claude Managed Agents handles returning users with a memory store, a named container of text files that outlasts any single session. Omar creates a brand new session for the visit and attaches the same store, reusing the resource definition from the earlier session. In the Python SDK:

```python
memory_resource = {
    "type": "memory_store",
    "memory_store_id": store.id,
    "access": "read_write",
    "instructions": "This customer's pet details. Check them first and update them.",
}
session_two = client.beta.sessions.create(
    agent={"type": "agent", "id": agent.id, "version": agent.version},
    environment_id=environment.id,
    resources=[memory_resource],  # same store, new session
)
```

The agent and environment can be created once and reused. In production he would typically keep one store per end user and map user IDs to store IDs in his own database. The feature is in public beta, and the API may change before general availability.